**Q: Marketing sent me three ideas: one sounds like a family name, one nods at a well-known institution, and one has a crest in the logo. What would the claude-for-legal `/clearance` skill look at for each?**

Three bars in the knockout table of Anthropic's ip-legal `/clearance` skill are relevant. According to that table, "primarily merely a surname" is flagged when the mark reads as someone's last name to the relevant consumer. False connection covers a false suggestion of connection with a person, institution or national symbol, and it is flagged when the mark invokes a specific identifiable person or institution. Prohibited matter is flagged when the mark contains flags, coats of arms, insignia or another specifically prohibited element. Each result is a flag for an attorney to evaluate.